Priya runs infrastructure for a logistics company and has just created a bucket in the company's own cloud account, where she wants Anthropic to write data from Claude usage. Her first job is to tell Anthropic that the bucket exists.

The Claude API call for this is Create External Storage, `POST /v1/organizations/external_storage`, a beta endpoint that needs `efs-2026-10-01` in the `anthropic-beta` header. It registers a bucket in the organization's own cloud account.

```bash
curl https://api.anthropic.com/v1/organizations/external_storage \
    -H 'Content-Type: application/json' \
    -H 'anthropic-beta: efs-2026-10-01' \
    -H "Authorization: Bearer $ANTHROPIC_API_KEY" \
    -d '{
          "provider_config": {
            "type": "aws",
            "account_id": "111122223333",
            "bucket_name": "freight-claude-data",
            "region": "us-east-1"
          }
        }'
```

A successful response doesn't mean the bucket has been checked. The new storage is saved with the status `pending_configuration`, and verification happens only when the storage is activated. Priya should leave the "bucket verified" item on her checklist open until then.